Every Monday, the two engineers behind a bike-rental booking service skim one page for anything that could break their Python integration. Last week one of them went looking there for a change in the terminal coding assistant they use, found nothing, and assumed nothing had shipped.

The page they read is the Claude Platform release notes. It lists changes to the Claude API, the client SDKs and the Claude Console, with the newest entries first, so it is the right place for their integration. Two neighbouring products are tracked elsewhere. Updates to Claude Code appear in the complete CHANGELOG.md in the `anthropics/claude-code` repository on GitHub. Release notes for Claude Apps are in the Claude Help Center. Their Monday routine needs the Claude Code changelog as a second stop, plus the Help Center if staff also use the apps.